A customer who holds their own bucket for safety data should plan on keeping it, along with any key and Anthropic's access to both. The platform serving that customer with Claude faces a limit too: once a workspace has used the bucket, deleting the bucket's storage destination is no longer possible for the platform. These conditions apply to a customer's own bucket in Enterprise Frontier Safeguards (EFS).